In a pull request at a fitness app company, a reviewer spots a long secret pasted at the top of a Python file. The author explains that it saves teammates from asking for access when they run the script that lists Claude's Slack workspaces.

The secret is an Enterprise Admin API key for the Claude Tag API, a beta for Claude Enterprise organizations that configures and audits Claude Tag, Claude's teammate role in Slack. This key shouldn't be shared or checked into source control. It belongs to the organization and keeps working even after the person who created it leaves.

The fix is to keep the key out of the file and supply it through `ANTHROPIC_API_KEY`:

```python
import anthropic

client = anthropic.Anthropic()

workspaces = client.beta.organization.claude_tag.slack_workspaces.list()

for workspace in workspaces:
    print(f"{workspace.id}: {workspace.slack.workspace_id}")
```

The key needs the `read:claude_tag` scope, plus `write:claude_tag` to make changes.